Orchestration, the Claude Platform pattern where one model delegates to a worker model, gave opposite results on two BrowseComp problem sets in Anthropic's measurements. BrowseComp is a benchmark for browsing agents. On 10 selected problems that the model reliably solved, a Claude Fable 5 orchestrator with one Claude Sonnet 5 worker averaged $6.45 USD per run against $11.99 USD for Claude Fable 5 alone, about half; delegated figures carry a measurement band of about 20%. On the full, harder set, Fable 5 alone reached the accuracy of the orchestrator configuration measured there at 22% to 30% lower cost.